An engineer at a circuit-board design firm wants an agent to run layout checks. The checks depend on an in-house simulator and a parts library that exist only on the firm's own servers. His first idea is to write a script that somehow copies everything into the hosted sandbox before each run.

Claude Managed Agents offers a better fit: a `self_hosted` environment. An environment defines where the agent's tools execute. With `self_hosted`, Anthropic still runs the agent loop, while the tools execute on the developer's own worker.

Three signals point to `self_hosted`: tools must run on the developer's own infrastructure, secrets can't leave that infrastructure, or the job needs binaries or data that the cloud container won't have. The simulator and parts library match the third signal. When none of the three applies, a `cloud` environment, with a sandboxed container provisioned per session, is the choice.